**Service account key as a shared secret for the Claude Code GitHub Action**

A service account key scoped to one Console workspace is an example of the credential to use when several repositories share a secret for the Claude Code GitHub Action. The general requirement is a Claude Console API key that keeps working after its creator leaves. An OAuth token should be avoided for a shared secret, because it is tied to the subscription of the person who ran `claude setup-token`.